Before the deadlines skill in the legal-clinic plugin adds an entry, it runs a pre-add duplicate check, and each handoff block from an intake passes through that check. Deadlines are accordingly kept apart: three surfaced deadlines mean three fenced blocks, never one merged block, and each opens with the same line.

```
/legal-clinic:deadlines --add
```

The one-block-per-deadline rule belongs to Step 7 of `/legal-clinic:client-intake` in Anthropic's claude-for-legal repository.